A lab technician at a fisheries research station sees her analysis stop with the number 1 and no obvious reason. She also noticed that on an earlier failed run, the same step seemed to start over before it finally gave up.

Both observations are explained in the troubleshooting reference of the nextflow-development skill, part of the bio-research plugin in Anthropic's knowledge-work-plugins repository. For nf-core pipelines, it lists exit code 1 as a general error. Unlike codes such as 137, which it attributes to running out of memory, code 1 names no particular cause, so the fix it gives is to check the log file `.nextflow.log` for details.

As for the repeated attempts, the reference says most nf-core pipelines automatically retry with 2x and then 3x resources before failing. That holds for most pipelines, which leaves room for exceptions.